**Making an invoice or bill close fully when the transaction's fiat value is off**

A blockchain payment in the TRES ledger may carry no fiat value at all, or one that differs from the amount on the ERP invoice or bill it pays. In either situation Claude asks a yes-or-no question with no default; for a mismatch it reads "Align tx fiat value from $X to $Y so the AP/AR closes fully? (y/n)". Only an explicit yes counts as consent. When the sub-transaction's `fiatValue` already equals the item's `origAmount`, nothing is asked. The TRES Finance plugin for Claude Code calls this fiat alignment in its `tres-invoice-bill-matching` skill.